The Files API groups five operations under one request limit: upload, list, retrieve, download, and delete. Claude Platform sets that limit per organization, so a call of any of the five kinds counts toward the same total. The Files API limit is separate from the Messages API rate limits, which are measured in requests, input tokens, and output tokens per minute.